**Q: I thought Anthropic's productivity plugin stored everything it learns about my workplace in the single `CLAUDE.md` file. Is that all there is?**

A: No. `CLAUDE.md` is the short working memory, and the plugin's `start` skill also has Claude create a `memory/` directory for deep memory during the first-run bootstrap. That directory contains four kinds of file:

- `memory/glossary.md` is the full decoder ring of acronyms, terms, nicknames and codenames.
- `memory/people/{name}.md` holds individual profiles.
- `memory/projects/{name}.md` holds project details.
- `memory/context/company.md` covers teams, tools and processes.

The skill tells Claude to place both `CLAUDE.md` and `memory/` in the current working directory.